Forcing the platform is legitimate in only one place when testing the claude-agent-sdk-python build scripts, according to the repository's verify skill. Two pieces are needed: a small runner that applies `patch.object(m.platform, "system", return_value="Windows")`, and a stub `powershell` that honours `$env:CLAUDE_CLI_INSTALL_SCRIPT` and reads the text passed with `-Command`. The case they serve is the download script's Windows path, which Linux cannot reach because it is gated by `platform.system() == "Windows"`.